To find out which organizations, services and databases exist in ClickHouse Cloud, and what the table schemas look like, a user can ask Claude to browse them. Tools named `get_organizations` and `get_organization_details` concern organizations, while `get_services_list` and `get_service_details` concern services. Databases and tables are matched by `list_databases` and `list_tables`. All six belong to the ClickHouse connector, the Claude marketplace listing that connects Claude to ClickHouse Cloud databases.